**If my code runs cleanly after the model ID swap to `claude-fable-5-2`, can I ship the old prompts as they are?**

Review them first. Several Claude Fable 5.2 behaviors show up without any code change, so requests that succeed don't prove that a carried-over prompt still gives the output you want. Style instructions are a clear case. Claude Fable 5.2 follows style rules closely, which means a hard limit on sentence length, such as "never exceed 15 words in a sentence," can leave its prose choppy. Read through prompts and harnesses designed for earlier models, look for rigid rules of that kind, and rerun your evals on Claude Fable 5.2.